**Claude Approvals availability**

Claude Approvals, a check that reports who still has to approve a pull request, is in public beta for Claude organizations on Team and Enterprise plans, as part of Claude Ship. It works on github.com, including GitHub Enterprise Cloud. Compliance settings limit who can use it. Approvals is not available with Zero Data Retention enabled, with the HIPAA configuration applied, or with customer-managed encryption keys (CMEK). Organizations with FERPA or Access Transparency settings can't start it.